The Skill delete operation in the Claude API's Skills API becomes more destructive after migrating off `skills-2025-10-02`:

```
DELETE /v1/skills/{skill_id}
```

With the beta header, this request returns a 400 error while any version of the Skill exists. Without the header, a single call deletes the Skill and all of its versions. SDK deletes behave the same way after migration, whether they go through `client.skills` or `client.beta.skills`. An application that treated the beta's refusal as protection has to add a check of its own before deleting.